**"bulk_deletion_audit_truncated" on a Claude project. Did a mass delete go through?**

No, that activity describes a failed request. In the Claude Compliance API, `claude_project_document_bulk_deletion_audit_truncated` means a bulk request to delete documents from a Claude project failed, and more documents were requested than were individually recorded in the audit log. `claude_project_file_bulk_deletion_audit_truncated` means the same for a bulk request to delete files.

When either one appears in `GET /v1/compliance/activities`, the individual audit log records cover fewer items than the request named, so counting them understates the size of the request.